Short test runs of a fitness-coaching agent always pass: it signs in to the wearable maker's service with OAuth and pulls a runner's workouts. The developer is about to release it on a self-hosted Claude Managed Agents server and hasn't yet run it long enough for a sign-in token to reach the end of its life.

One setting should come before release. On a self-hosted server, OAuth token refresh works only when the host of the token endpoint is allowed. If that host isn't allowed, the agent loses access when its token expires, a failure that brief tests with a fresh token won't reveal. The developer should find the host that the wearable maker uses for its token endpoint, allow it on the server, and repeat this for every other OAuth service the agent connects to.